**Message Batch creation under a customers-only restriction**

Message Batch creation fails for any organization that Anthropic has limited to billing customers in Claude Platform linked billing (beta). Such an organization can't pay for requests itself and can't use Message Batches. The Claude API answers the attempt to create a batch with `403 permission_error`, and no error code accompanies it.